Periodic re-resolution of vault credentials lets a running Claude Managed Agents session (beta) pick up changes with no restart. It covers rotation, archival and deletion of a credential. It also covers updates to `injection_location`, the setting on environment variable credentials that chooses whether the secret is substituted into request headers, the request body, or both. Once the session's credentials are re-resolved, the new locations apply to its subsequent outbound requests.